Ending a user's workspace membership from a terminal takes one curl command against the Claude API. Set `WORKSPACE_ID`, `USER_ID` and `ANTHROPIC_API_KEY` in the shell, then run:

```bash
curl https://api.anthropic.com/v1/organizations/workspaces/$WORKSPACE_ID/members/$USER_ID \
    -X DELETE \
    -H 'anthropic-version: 2026-10-21' \
    -H "Authorization: Bearer $ANTHROPIC_API_KEY"
```

Authentication here is the API key sent as a Bearer token, while the `anthropic-version` header is optional. The endpoint behind this command is Delete Workspace Member.